Supplying Microsoft Entra ID tokens to Anthropic's Python SDK takes a token provider and one client argument. This example calls a Microsoft Foundry deployment of Claude Opus 5.5 that kept its default name. A deployment with a custom name needs that name in `model`, and `example-resource` stands for your Foundry resource, which must have Entra ID authentication enabled.

```python
from anthropic import AnthropicFoundry
from azure.identity import DefaultAzureCredential, get_bearer_token_provider

token_provider = get_bearer_token_provider(
    DefaultAzureCredential(), "https://ai.azure.com/.default"
)
client = AnthropicFoundry(
    resource="example-resource",
    azure_ad_token_provider=token_provider,
)
message = client.messages.create(
    model="claude-opus-5-5",
    max_tokens=1024,
    messages=[{"role": "user", "content": "Write a haiku about rain."}],
)
print(message.content)
```

The argument that hands the provider to `AnthropicFoundry` is `azure_ad_token_provider`.